**Q: Scripting Claude Code plugin management in CI. Can I assume exit status is only ever 0 or 1?**

For most subcommands, yes, but there are two exceptions. Every `claude plugin` subcommand in Claude Code exits `0` when it succeeds and `1` when it fails. On top of that, `claude plugin validate` can return `2`, which signals an unexpected error, and `claude plugin eval` adds further exit codes of its own.

A script that treats any non-zero status as a problem handles all of these. One that tests specifically for `1` would miss the `2` from `validate` and the extra codes from `eval`, so write the check as "not zero" unless you want to handle each code separately.